Nothing obvious is left to try. The developer of a theater's script-notes tool on Claude Platform on AWS has compared the key policy, confirmed the region and checked her permissions, and the company's encryption key still refuses to attach.

AWS keeps a record of the refusal. For customer-managed encryption keys (CMEK), the next step is CloudTrail in the account that holds the key, where she searches for the denied `kms:` event. That event names the calling principal, showing who was turned away. For cryptographic calls it also shows the encryption context, which she can hold up against the conditions in the key policy.

Once the event points to the cause, she fixes it and clicks **Save** again. Claude Platform on AWS has no **Verify** step, so saving is how the corrected key gets tested.